**I've worked with a few of the Claude for Manufacturing skills, and I had trade-study-report down as a step in Chain 4. Is that correct?**

No. The trade-study-report skill in the Claude for Manufacturing plugin is not part of any named chain. It consumes directly from design-space-explore, the skill whose variant manifest it can read scores from. Chain 4 is mentioned only as a comparison: the link between design-space-explore and trade-study-report is described as the same producer-consumer relationship that breakdown-diagnosis has with daily-production-report in Chain 4. Producer-consumer means that one skill makes an output and another takes it as input. For the trade study pair, design-space-explore is the producer and trade-study-report is the consumer.